**Q: My Windows bot built on Zoom's Meeting SDK just handed me an error code and I have no clue what it means. Does the Zoom plugin for Claude have somewhere I can look these up?**

It does. Open the Common Issues guide at `troubleshooting/common-issues.md` in the `zoom-meeting-sdk-windows` skill, part of the partner-built Zoom plugin in Anthropic's knowledge-work-plugins repository. The guide holds error code tables for the Zoom Windows Meeting SDK in six categories: SDKERR, AUTHRET, Login, BO, Phone and OBF.

One caution applies. The skill's documents are based on SDK v6.7.2.26830, and the skill notes that error codes may be different in other versions, so confirm which release your bot uses when you read the tables.